**Q: Claude Cowork says it finished my report, but I've looked in the folder where I expected it and there's nothing there. Where did it go?**

There are two things to check. First, confirm that you granted Claude the appropriate file access permissions. Second, review the output location that Claude specified when it completed the task, since it may differ from the place you were looking. If you meant Claude to work in a folder on your computer, that requires Claude Desktop. On accounts where **Chat** and **Cowork** are separate options, select **Cowork**, click **Project or folder** below the message box, and choose the folder. On claude.ai the picker reads **Project** and lists your projects.